# Porting guide: replacing a homemade browser tool with `browser_toolset_20260801`

Suppose your Claude Messages API application has a user-defined tool for driving a browser, and you want Anthropic's browser use tool in its place. That tool is a client toolset, and several habits from user-defined tools don't carry over.

**Stop writing the definition.** One `tools` entry declares a fixed set of member tools, and Anthropic supplies their names, descriptions and input schemas. The entry has no `name`, since the dated `type` determines the members, and additional members appear only under a new dated `type`. The optional fields are `configs`, `cache_control` (on the entry only) and `allowed_callers` (only `["direct"]`). Your application still executes each call.

```json
{ "type": "browser_toolset_20260801" }
```

**Remove what the API rejects.** Each old setting below produces an `invalid_request_error`:

| Old setting | What to do |
| --- | --- |
| `strict: true` | Delete it. |
| `input_examples` | Delete it. |
| Code execution caller in `allowed_callers` | Delete it. Programmatic tool calling isn't supported. |
| `tool_choice` of type `tool` naming the toolset or a member | Use `auto`, `any` or `none`. |
| `fine-grained-tool-streaming-2025-05-14` beta header | Stop sending it. Streaming delivers a member's `input` in one complete `input_json_delta`. |

**Rewrite the dispatcher.** If your old tool switched on an `action` field, that code must change, because a member's `input` holds only its parameters. The `tool_use` block gives the member in `name` and `browser` in `toolset_name`. Route on both values, since custom tools and the computer use toolset can reuse names such as `screenshot`.